The `max_tokens` stop reason ends Anthropic's Python async tool loop tutorial program early, because the loop accepts only two stop reasons from the Claude Messages API:

```python
if response.stop_reason not in ("tool_use", "end_turn"):
    print(f"Claude stopped early: {response.stop_reason}")
    return
```

When the output reads `Claude stopped early: max_tokens`, the fix is to raise `max_tokens` in the loop's request and run the program again. A 400 error that makes the program exit is a different problem: its message can be looked up in Anthropic's list of async tool errors.